A team lead finds that a stored memory reads differently than it did last week. She wants to know when it changed and who changed it.

The `anthropic_beta_bedrock_memories` data source in the Anthropic Terraform provider answers the first question directly. Each memory has two timestamps in RFC 3339 format: `created_at` tells when the memory was created, and `updated_at` tells when it was last changed.

The author takes one more step, because the listed memory has no field for it. Each memory carries `memory_version_id`, the `memver_...` ID of the memory version that holds its current content. That version has a `created_by` field, which shows who made the change. She reads `updated_at` and `memory_version_id` from the `items` list, then looks at `created_by` on the version that the ID references.